Priya builds an internal dashboard for a support team. One tile shows the background job that tidies the team's agent memory, and she needs to know every state the job can report so that each gets its own label.

That job is a dream in the Claude API's Dreams API, a beta that needs the `dreaming-2026-04-21` header. A dream reads a memory store and past sessions, then writes a reorganized version of the store. Its `status` field takes one of five values: `pending`, `running`, `completed`, `failed`, or `canceled`. The last three are final, so a dream that reaches one of them never changes status again, and her polling can stop there. A newly created dream comes back as `pending`. Because the API is in research preview, request and response shapes may change without the usual deprecation period.